Three different time windows govern one pull of household data. Every future-dated capital call the platform returns is kept, with no trimming to the lookback period. Private-fund cash movements span the lookback window and stop at the advisor's cutoff date when there is one. Balances, household assets under management and the investment policy statement target are simply the latest reported. This split defines the portfolio-platform read in Step 2 of alts-brief, a skill in Anthropic's Claude for Financial Advisors plugin.